**Q: I'm on Canva Teams, so I assume the canva-creator skill in Anthropic's small-business plugin can autofill our brand templates. Right?**

No. According to the skill's Canva Connect API reference, autofilling brand templates requires Canva Enterprise. The same is true of reading brand templates and uploading assets to the brand kit.

A Teams account can do three of the things in the reference's tier table. It can create designs and list its own designs, as every tier can: Free, Pro, Teams and Enterprise. It can also upload user assets, which is available on Pro, Teams and Enterprise but not on Free. In that table Pro and Teams have identical access, so moving from Pro to Teams adds no brand template features.